Claude's memory, as Anthropic described it on August 25, 2026, updates during a conversation. Claude adds topics to memory while the user chats, instead of summarizing conversations after they end. If a user mentions that a project deadline moved to September, the next conversation already knows it, and the user never has to say "remember this." Memory can be paused or reset by the user at any time.